Research assistant Noor has just let Claude start controlling her desktop, and for a first job she is tempted to type "clean up my whole project" and walk away.

A smaller start is wiser. Computer use, in beta for Pro, Max, and Ultra plans in Claude Cowork and Claude Code on Claude Desktop, has no sandbox between Claude and her desktop, apps, and browser, so Claude acts on them directly. Anthropic's system scans for signs of prompt injection, and Noor can stop Claude at any point, but Claude makes mistakes, attacks keep evolving, and no safeguards are perfect. Anthropic recommends beginning with trusted apps and simple tasks like research or organizing, writing specific and carefully tailored prompts, and monitoring Claude's work, especially early on. Asking Claude to gather notes on one topic from one named folder, while she watches, follows that advice.